**Hi! I'm planning an MCP tunnel for our Claude Enterprise org, but none of our hosts talk to the internet directly. Everything leaves through a corporate HTTP proxy. Does that kill the idea?**

No, that layout is supported. The tunnel stack, meaning the containers you run in your network to connect a private Model Context Protocol (MCP) server to claude.ai, needs outbound connections to Anthropic, and it can make them through an HTTP forward proxy.

Keep two proxies apart when you plan. Your forward proxy sits between the stack and Anthropic and carries the outbound traffic. The stack's own `mcp-proxy` container has a different job: it matches each incoming request's hostname to a route that points at one of your MCP servers.